While writing an onboarding handout for a licensing bureau, trainer Ahmed Saleh got stuck on one line. Staff type their agency credentials in a browser, so he wanted to explain what the desktop app ends up holding and where it keeps it.

For Claude Desktop connected to Claude for Government, the answer is a session. A user picks **Sign in with your organization**, signs in through the default browser, confirms that the pairing code there matches the code in the app, and approves. After that approval, Claude for Government issues the app a session belonging to that user. Claude Desktop keeps the session on the device and stores it in encrypted form.

Ahmed's handout line became: "After you approve in the browser, the app receives your session and saves it, encrypted, on your computer."